**Claude Code features that vanish without an error**

Some Claude Code capabilities fail quietly behind an LLM gateway: requests succeed, yet the feature is missing. This happens when the capability has no body field and lives only in a beta header, because removing the header leaves the upstream with no sign of the request. Passing `anthropic-beta` through exactly as received prevents the loss. The header-only features affected in this way are extended context and interleaved thinking.